First choose between a key that acts as you and a key that acts as a service account. Next create that key, then put it where the Claude API integration reads its credential, and finally take the old key out of service. These four steps (decide the type, create, deploy, retire) are how a legacy workspace API key on Claude Platform is replaced with a personal or service account key. The order is fixed that way, so the workspace key is stopped only after its successor is deployed.